A regulatory affairs specialist at a device company has seen one protocol that asks only "caused by the product, yes or no" and another with several shades of likelihood. She needs to know whether one of them is the required form for her own trial.

The NIH/FDA clinical trial protocol template in the clinical-trial-protocol skill, from Anthropic's anthropics/healthcare repository, allows for both. Its instruction under 8.3.3.2 says that all adverse events have their relationship to the study intervention or to study participation assessed "with a level of specificity appropriate to the study design." Some protocols may use a binary assessment (related/not related), and others may have a scale of relatedness. What she must do is match the level of detail to her design and describe in the protocol the method for determining the relationship of an adverse event to the study intervention.